# Escalation map: when EFS setup needs the Anthropic account team

Several points in setting up Enterprise Frontier Safeguards (EFS, beta) on Claude Models on Google Cloud (Anthropic managed) call for a pause. This map shows what to check first and when to make contact.

| Situation | Check first | Next move |
| --- | --- | --- |
| The Verification Portal never asks about protected health information (PHI) | Whether the company has both a Business Associate Agreement (BAA) and Legacy Zero Data Retention (ZDR) | With both, confirm nothing about the current organization and use EFS in a new one. Otherwise, ask the account team to add the no-PHI record. |
| No access, or the portal won't open | The portal card's label: **Apply** means apply, and **View** means already applied (click **Finish setup** if offered, or wait for the decision) | If neither explains it, contact the account team or support. |
| The **Enterprise Frontier Safeguards** card is unavailable at workspace creation, with Legacy ZDR | The bucket's **Test setup** result | Don't create the workspace. If the test passed, make contact. |
| The card can't be selected on the Data retention page | The bucket's **Test setup** result | If the test passed, make contact. |
| **Safety Case and Transcript storage** isn't shown | Nothing | Make contact before saving. |
| The Claude Console refuses the bucket | Nothing | Make contact before connecting another bucket. |
| A move to a different bucket is wanted | Nothing | Ask first. The tie between bucket and organization should be treated as permanent, and the storage destination can't be deleted. |

One case needs no escalation. An organization without Legacy ZDR that can't select the card at creation creates the workspace anyway, switches the Data retention page from **Organization** to that workspace, selects the card, storage and optional key, and saves once at the end.